**I've got an `admin_request_created` event with `request_type` set to `enable_connector`. Which field tells me the connector?**

None does; this Activity Feed activity doesn't name the connector. It's recorded when a member asks for a connector in claude.ai, and what it gives you is the member, as the actor, plus the `request_type` value `enable_connector`. To learn which connectors members have asked for, read `GET /v1/organizations/connector_requests` in the Connectors API, and its `/{directory_connector_id}/requesters` path for the individual asks. That API is in beta for Claude Enterprise organizations, needs the `anthropic-beta: ce-connectors-2026-09-16` header, and is unavailable with HIPAA readiness enabled. The feed itself takes `read:compliance_activities` or `read:org_audit`.